A blocked-host 403 in a `limited` Claude Managed Agents sandbox (beta, header `managed-agents-2026-04-01`) is an error whose message names the host that was blocked. It is a separate problem from the sandbox-restriction errors that the Claude API returns for restricted calls, which are fixed by moving calls out of the sandbox. For the blocked-host case, check which hosts the cloud environment's networking configuration allows.